**As an admin I still set `pluginDigests` in our Claude Code managed settings. Does it do anything, and what decides whether a plugin counts as ours?**

Since Claude Code 2.1.325, `pluginDigests` is deprecated and ignored, so it has no effect. The same release changed which plugins count as the organization's. A plugin from a remote marketplace qualifies when managed settings declare it, enable it, and list it in `prependPlugins` or `appendPlugins`. Make sure the plugins you deploy from remote marketplaces meet those conditions in managed settings.